# Questions and answers on the Linux Zoom Meeting SDK bot example

These answers cover the C++ bot example in the partner-built Zoom plugin, found in the anthropics/knowledge-work-plugins repository. The bot joins a Zoom meeting as a visible participant.

**Does the bot join with video and audio on?**
Video is off and audio is on. Bots typically don't send video, while audio is required for transcription.

```cpp
param.isVideoOff = true;   // Bots typically don't send video
param.isAudioOff = false;  // Need audio for transcription
```

**`Join()` returned `SDKERR_SUCCESS`. Is the bot in the meeting?**
That result alone doesn't say so. The bot still has to hear from the SDK's `onMeetingStatusChanged` callback. The implementation depends on your callback handling, but the typical approach pairs a mutex with a `std::condition_variable` and limits the wait to `join_timeout_ms`:

```cpp
std::unique_lock<std::mutex> lock(callbackMutex);
bool success = callbackCV.wait_for(
    lock,
    std::chrono::milliseconds(config.join_timeout_ms),
    [this]{ return joinSuccessful || ownerNotPresentError; }
);
```

**What if `Join()` returns an error instead?**
A helper named `shouldRetryJoin` classifies it. `SDKERR_NETWORK_ERROR` and `SDKERR_SERVICE_FAILED` point to network or server issues and are retried. `SDKERR_WRONG_USAGE`, `SDKERR_INVALID_PARAMETER` and `SDKERR_MODULE_LOAD_FAILED` are configuration errors and are not. Any unknown error is retried by default, to be safe.

**Which settings matter if the network fails after the bot has joined?**
Mid-meeting reconnection has its own two parameters. `reconnect_max_attempts` should go up for unstable networks or critical meetings and down for batch or cost-sensitive processing. `reconnect_base_delay_ms`, the initial delay before reconnecting, should go up when latency is high, as with international connections, and down on a local, low-latency network.